`handbook-updates` is a skill in the Employment Legal plugin for Claude. It diffs a proposed handbook change against the current version, meaning it compares the two, and then flags ripple effects and state supplement impacts. The plugin's listing says to use it when a user says things like "update the handbook", "add this to the handbook" or "handbook change".